An admin who filled in **OTLP endpoint** for Claude Desktop may not want developers' Claude Code terminals reporting to the same OpenTelemetry collector. Terminals can be left out with one addition to the JSON under **Organization settings > Products > Claude Code** in the Enterprise Admin Console. One side effect needs checking first: any collector named in the computer's managed settings loses its export as well. The entry to add sets the variable `CLAUDE_CODE_ENABLE_TELEMETRY`:

```json
"env": {"CLAUDE_CODE_ENABLE_TELEMETRY": "0"}
```